A museum audio-guide company is setting up a new Claude organization, and its engineer wants a nightly bot to give itself full administrative rights on first boot so nobody has to touch a browser.

Claude Platform doesn't let automation take that step. A CI or automation workload reaches the Workload Identity Federation (WIF) endpoints of the Admin API through a federation rule with `oauth_scope: org:admin`, and a person must create that rule in the Claude Console. Handing a workload organization-admin access is meant to be a deliberate human action.

The manual work is small. An administrator creates the rule once for each organization and points it at a service account whose `organization_role` is `admin`. From then on the bot can manage federation issuers and workspace-scoped federation rules through the API.